**Why the Code tab keeps asking before terminal commands**

Ana, a developer on a benefits agency's web team, works in the Code tab of Claude Desktop with Auto mode on. Every time Claude wants to run something in the Terminal panel, even a simple directory listing, a prompt asks for her approval. She suspects the mode is not working.

The behavior came with Claude for Government release 2026.10.21.1. It changed the Code tab to ask the member before each command Claude runs in its Terminal panel, even in bypass-permissions or Auto mode, while the **Blocked shell commands** setting lists any command.

One entry in that list is enough to trigger a prompt for every Terminal panel command, not only for the listed one. Switching from Auto mode to bypass-permissions mode would not remove the prompts. Ana can ask her admin whether **Blocked shell commands** has entries.